Diego has just stood up a telemetry collector for his startup and wants quick proof that Claude Code metrics reach it. His plan was to code for an afternoon and then see whether any numbers turned up.

A simpler check exists. Claude Code's OpenTelemetry environment variables are set before running `claude`, so he exports them first and then starts a session:

```bash
export CLAUDE_CODE_ENABLE_TELEMETRY=1
export OTEL_METRICS_EXPORTER=otlp
export OTEL_EXPORTER_OTLP_PROTOCOL=grpc
export OTEL_EXPORTER_OTLP_ENDPOINT=http://localhost:4317
claude
```

Next he looks in his backend for the `claude_code.session.count` metric, which Claude Code emits when a session starts. Its arrival confirms that the configuration took effect. That check suits setups that export metrics; for a logs-only setup, he would submit a prompt and look for the `claude_code.user_prompt` event.